**I assumed the Bitmovin connector's Observability tools in Claude had nothing for looking up filters or metrics. Is that the case?**

That assumption is mistaken. The Bitmovin connector for Claude lists two Observability tools for filters, `observability_getAvailableFilters` and `observability_searchFilters`, and a matching pair for metrics, `observability_getAvailableMetrics` and `observability_searchMetrics`. Each pair has one name built on "getAvailable" and one built on "search". A fifth tool, `observability_peekAllLicenses`, covers licenses. These five are listed alongside the connector's impression and query tools under the same `observability_` prefix.